Teams whose Claude models are deployed on Microsoft Foundry can point their CI security scans there. The workflow needs `id-token: write` in `permissions` and an `azure/login@v2` step with `client-id: ${{ vars.AZURE_CLIENT_ID }}`, `tenant-id: ${{ vars.AZURE_TENANT_ID }}` and `allow-no-subscriptions: true`. The scan step takes four inputs:

```yaml
          use_foundry: "true"
          foundry_resource: your-resource-name
          default_sonnet_model: claude-sonnet-5
          default_opus_model: claude-opus-4-8
```

`foundry_resource` carries the real resource name. That step uses `anthropics/claude-plugins-official/plugins/claude-security`, the Claude Security plugin's GitHub Action.